"Get started with Claude Managed Agents" is a Claude Academy resource written for developers. It shows how to create a first autonomous agent with the Claude API. Claude Managed Agents, its subject, is a suite of APIs for production-ready agents whose tools, environments and success criteria the developer defines. The resource is grouped under building your own multiplayer agent.